A mock interview coach streams replies from Claude Opus 5.6 and shows the model's reasoning in a drawer. Testers file two complaints: the drawer fills all at once after a wait, and now and then it never fills, though the reply finishes normally.

Both are known behaviors of `display` `"summarized"`, the Claude API value in `thinking` that returns a summary of the reasoning, on Claude Opus 5.6 and Claude Sonnet 5.6. First, in a stream, each summary arrives only after the reasoning ends. No request setting changes that timing, so the client keeps the stream open. Second, a thinking block can come back empty even in a response that ends normally.

The developer lets the drawer handle an empty block. To fill the wait, the app can stream an estimated token count or request thinking titles in place of summaries, both in beta.